`references/resources-and-prompts.md`, `references/elicitation.md` and `references/server-capabilities.md` are reference files of the `build-mcp-server` skill, part of Anthropic's `mcp-server-dev` plugin. The first covers resources and prompts, the two non-tool primitives of a Model Context Protocol (MCP) server. The second covers elicitation, which is spec-native user input in the middle of a tool call, along with a capability check and fallback. The third covers instructions, sampling, roots, logging, progress and cancellation.